**Q: For the Sentry triage quickstart on Claude Managed Agents, I assume I need a box somewhere running cron to kick off the daily report?**

No. In the Sentry triage quickstart (`managed-agents/sentry` in anthropics/claude-quickstarts), no host process stays running. Both the cron schedule and the refreshable Sentry OAuth credential live on Anthropic's platform. The schedule uses this expression:

```
0 9 * * 1-5
```

That means weekday mornings, at 9 AM Eastern. When the schedule fires, it triggers a deployment, and the deployment starts a Managed Agents session in which the agent does the triage and writes `TRIAGE_REPORT.md`. You run the setup scripts on your own machine, but the scheduled runs do not depend on a process there.